**My spreadsheet of end-of-life info gets built by opening each Claude model's overview one at a time. Surely there's a less tedious way?**

There is. Claude Platform has a single page for this, called "Model deprecations", and its scope is every Claude model. It gives two kinds of information. One is lifecycle status, meaning where a model currently stands, such as whether it is active. The other is retirement commitments, meaning what Anthropic has committed to about when a model can be retired. As an example of the second kind, the commitment for Claude Mythos 5 is retirement not sooner than June 9, 2027.

The address is https://platform.claude.com/docs/en/about-claude/model-deprecations. Since the page covers all Claude models, you can fill both the status column and the retirement column of your spreadsheet from it.